**Private Directory scopes in Zoom Phone**

The Private Directory group of the Zoom Phone API has four endpoints in the Zoom plugin's `granular-scopes.md`, part of Anthropic's knowledge-work-plugins repository. `phone:write:private_directory_member` adds members, `phone:update:private_directory_member` updates a member, `phone:delete:private_directory_member` removes a member, and `phone:read:list_private_directory_members` lists members. These granular OAuth scopes all appear in `:admin` and `:master` variants.

```
phone:write:private_directory_member:admin
phone:update:private_directory_member:admin
phone:delete:private_directory_member:admin
phone:read:list_private_directory_members:admin
```